**Q: It used to drive me mad in Claude Code: I'd be halfway through reading a permission prompt and a newer one would land on top of it. Was that ever fixed?**

It was changed on October 1, 2026. Claude Code 2.1.287 made waiting permission prompts show oldest first, so a new prompt no longer covers the one you are reading. One exception remained: prompts with a countdown still open on top. The previous release, 2.1.286 (September 30, 2026), had added a count such as "2 of 5" to the permission prompt when several requests stack up, which shows how many are in the pile.